**For our funnel metrics, I count every `access_denied` redirect from Claude sign-in as "user refused consent." Is that accurate?**

It overcounts refusals. In signing in with Claude (beta), `access_denied` on the redirect means that the person either declined or can't approve the request.

Some people can't approve any sign-in request. One example is a person who belongs only to Claude Enterprise organizations, where one of those organizations has verified their email domain. That person's `access_denied` says nothing about their choice.

A label such as "sign-in didn't complete" fits the metric better, and it's also what the app should explain to the person. Don't assume that they declined, and offer another way to log in.